After a certificate file passed through a chat thread and two inboxes, an esports league's developer wonders whether the administrator uploaded the correct one. The file is `ca.crt`, the certificate authority (CA) for an MCP tunnel in Claude Enterprise that links Claude to the match results server.

A fingerprint comparison settles it. In the directory that holds `ca.crt`, print its SHA-256 fingerprint with OpenSSL 3:

```bash
openssl x509 -in ca.crt -noout -fingerprint -sha256 | cut -d= -f2 | tr -d : | tr A-F a-f
```

The Owner copies the full fingerprint from the row just added on the tunnel's page, and the developer compares the two values. If they differ, the Owner revokes only that new row and adds the file again. Other rows stay untouched, because revoking a CA that is in use makes requests fail.